Decision & Notification is Subskill 2 of the Prior Authorization Review Skill, the Claude Code skill in anthropics/healthcare that automates a health insurance payer's prior authorization review. The skill lists this second and final stage as taking 1-2 minutes. It produces two outputs, the final decision file and a notification letter for the provider:

```
waypoints/decision.json
outputs/notification_letter.txt
```